webhooks-impl is a skill in the Xsolla AI Toolkit, a plugin in the Claude marketplace on claude.com. It implements and validates the backend that receives Xsolla webhooks for a headless web shop. These webhooks are server-to-server notifications, and the ones the skill handles include `user_validation`, `payment` / `order_paid` and `refund` / `order_canceled`.